Long refactoring jobs in a subtitle-editing tool stall whenever the inexpensive coding agent has to make a design decision hours into the task. The developer does not want a pricier setup on every step.

An advisor arrangement addresses this: an executor model does the work and consults a second model, the advisor. Evidence comes from DeepSWE, Datacurve's 2026 benchmark of 113 original long-horizon engineering tasks across five languages, checked by program-based verifiers. There, a low-effort Claude Sonnet 5 executor with an advisor scored 23 points above the same executor alone.

The conditions matter when applying that number. The pairings ran twice each on August 7, 2026, with advisor tokens metered per request. They used a client-side advisor loop rather than the Claude Platform advisor tool, with identical accounting. The developer can try either route on the subtitle tool's own tasks and compare run totals, advisor tokens included, divided by task count.